**I just installed the Discord plugin for Claude Code and there's no `access.json` anywhere. That means the install is broken, doesn't it?**

No. The Discord channel plugin keeps its state in two files under `~/.claude/channels/discord/`. The `.env` file holds the bot token as `DISCORD_BOT_TOKEN`, and `access.json` holds the access policy. The directory might not exist yet if the plugin's server hasn't run, so the `/discord:configure` skill treats a missing file as "not configured" and not as an error.

When `access.json` is absent, the defaults apply: `dmPolicy: "pairing"` and an empty allowlist. Under pairing, someone who sends the bot a direct message gets a code, which you approve with `/discord:access pair <code>`.